At a game studio, engineers work with Claude Code on their laptops and producers run Cowork on theirs. A tooling developer has been asking people to paste their conversations into a shared folder so that the team can review how tasks were handled. Few remember to do it.

The Compliance API's local session endpoints replace the folder. They return Cowork, Claude Code, and other sessions that users run on their own machines or in Claude add-ins, provided the user was signed in with a Claude Enterprise account. Authentication uses a Compliance Access Key, created in claude.ai, with the `read:compliance_user_data` scope, so an existing key with that scope works here as well. Coverage is stable for Cowork, Claude Code, and Claude for Microsoft 365 sessions, while sessions in the add-ins for Google Docs, Google Sheets, and Google Slides are covered in beta.